`inline_agents: {"type": "disabled"}` limits multiagent work in Claude Managed Agents (beta) to agents that you list. Placed under `subagents`, it confines the agent's own delegation to the roster. Placed under `workflows`, it stops a workflow (a program running many agents in the background) from defining agents. Wherever it is set, the neighboring `predefined_agents` list needs one or more agents, or the API answers with a 400. It belongs to the `multiagent_20261001` type, which Amazon Bedrock does not accept. Python, entries elided:

```python
"subagents": {
    "type": "enabled",
    "predefined_agents": [...],  # at least one
    "inline_agents": {"type": "disabled"},
}
```